**I wanted a picture of my volcano plot for a slide, but I clicked download and got a data file. What did I do wrong?**

You used the other download icon. For a cell map or gene expression view in Claude Science, there are two. The icon inside the viewer saves the view as a PNG, which is the one for your slide. The icon at the top of the panel saves the data file.

Be aware of what these files contain: they include your sample names and gene levels. Check them before you share the chat or share a single result. The two icons and the warning apply to single-cell maps and gene expression views alike.